A program manager at a nonprofit wants a timeline of how a grant-writing project in Claude was opened up to colleagues. The volunteer helping her expects an alphabetical list or one grouped by role, and plans to re-sort it by date.

That step is not needed. The Claude Compliance API's List project collaborators endpoint, `GET /v1/compliance/apps/projects/{project_id}/collaborators`, returns its `data` array sorted chronologically by `granted_at`, the RFC 3339 timestamp of when each collaborator was granted access. When two entries have the same `granted_at`, the tie is broken by the UUID of the underlying role assignment.

The volunteer can build the timeline from the order in which entries arrive. Two caveats shape how he reads it: entries cover active role assignments, and the order among same-timestamp entries comes from the assignment UUID. A view grouped by `role` or `type` is something he would arrange himself.